**Do the Claude in Chrome safety check logs list every URL I visit?**

*A coworker told me that Anthropic's basic logs for the extension's site check include URLs and page text. We use it with Claude Desktop on third-party (3P).*

Your coworker is mistaken about these logs. The basic Claude in Chrome safety check logs that Anthropic retains hold four things: the user's account ID, IP address, the request's timestamp, and the OS/Chrome version. URLs, page content, and prompt content aren't in them. There is a separate record when a checked site turns out to be on Anthropic's site safety list. It includes the site's host name but carries no account ID, organization ID, or IP address.